Duplicating or cloning a seller's own Etsy listing for a similar product can be done while keeping the facts, photos, options and personalization of the existing listing. The text is written new. Within Create Listing for Etsy, a plugin in the Claude marketplace, this task belongs to the skill named copy-a-listing.